**An integration that left the risk envelope unchanged**

An AI integration that "didn't expand our risk envelope" is how one product leader characterized bringing Claude into his company's platform. He also found the work straightforward on three fronts: technical, security and infrastructure. The route was Amazon Bedrock, and the speaker was Stephen O'Brien, who heads the Product team at the workflow orchestration and automation company Tines and was quoted in an Anthropic customer case study.